Headlines, offers, calls to action, signup forms and success messages are the pieces of popup text that one Claude marketplace plugin is listed as writing. A site owner who needs wording for any of these parts of a popup can turn to that plugin, which is called Popups Design & Copy - Automations.app.